**If Claude's code runs in a sandbox, does my tool run in there too? Walk me through who does what.**

You still supply the tool results yourself. Programmatic tool calling on the Claude API, with a supported model such as `claude-opus-5-6`, proceeds in this order:

1. Claude writes Python that calls your tool as a function, possibly several times, with preprocessing and post-processing logic around the calls.
2. Claude runs that code in a sandboxed container through code execution.
3. At a tool call, execution pauses and the API returns a `tool_use` block.
4. You provide the result, and execution resumes.
5. After all code execution completes, Claude receives the final output and continues the task.

The code execution tool must be version `code_execution_20260120` or later.